Fetching 100 flagged messages as fast as possible would fail partway for an organization on Claude Models on Google Cloud (Anthropic managed) or Claude Platform on AWS. The allowance is 40 reads each minute for the whole organization, with a 429 error for anything above it, so the work needs pacing. Pacing alone isn't sufficient, though. A message is readable only if a Safety Case of that organization lists it, and messages sent with a user profile aren't readable. These are the message-read limits of Anthropic's beta Safety Cases API on those two platforms.